A developer at a small startup is comparing voice vendors and is tired of wiring up a different interface for every speech model he wants to try. He asks how broad one provider's catalog really is before connecting it to Claude.

For Speko, its Claude marketplace listing supplies the figures. Speko describes itself there as a voice AI platform built around voice agents that make and take phone calls. It says it offers one API across 73 text-to-speech models, which turn written words into audio, 54 speech-to-text models, which turn audio into words, and 20 speech-to-speech models, which take speech in and give speech back. These counts are Speko's own claim in the listing, and they describe the catalog behind the plugin that Claude connects to.